A key such as "The current status of the request" is too long for a field in a Zoom Team Chat chatbot card, where a field is a key paired with a value. The single word "Status" is the preferred replacement, with the value "Active" left unchanged. Short keys with informative values are the field formatting advice given by the message card reference in the partner-built Zoom plugin, which shows the recommended form this way:

```javascript
{ "key": "Status", "value": "Active" }
```